**Who keeps the conversation going after a tool call?**

*A newcomer asks:* I'm learning tool use with Claude in Go. When Claude asks for my function, am I supposed to call it, send the result back and repeat by hand? Is there a helper, and is it stable?

*Answer:* The Anthropic Go SDK has a helper called the tool runner, `BetaToolRunner`, provided via the `toolrunner` package. It runs that conversation loop automatically, and so it is recommended over writing the loop yourself. On stability: the tool runner is a beta feature, and it works with the SDK's Beta-namespace types such as `BetaTextBlock`. A manual loop still has its place when a person must approve a tool call first, or when you need custom logging or conditional execution.